A team starts using Claude in Microsoft Foundry in a second Azure region, and its first request there fails. One possibility is that the region does not offer that model or deployment. It is also worth confirming that someone deployed the model, and that `model` (`Model` for C# and Go) holds the deployment name. These three checks are the troubleshooting steps for `Deployment not found` and `Model not found`.